`bedrock` and `aws` are both AWS-related packages in the Anthropic Go SDK, but they target different platforms. The package at `github.com/anthropics/anthropic-sdk-go/v2/bedrock` is for Amazon Bedrock. The package at `github.com/anthropics/anthropic-sdk-go/v2/aws` is for Claude Platform on AWS and is available in beta. The latter is imported under the alias `anthropicaws`.

```go
import (
	anthropicaws "github.com/anthropics/anthropic-sdk-go/v2/aws" // Claude Platform on AWS (beta)
	"github.com/anthropics/anthropic-sdk-go/v2/bedrock"          // Amazon Bedrock
)
```